A junior developer, Dele, drafts three lines for his team's Claude notes and asks whether they are useful. One describes a class, and two are good habits he learned in training:

```markdown
The `UserService` class handles user operations.
Always write tests for new features.
Use meaningful variable names.
```

All three appear as bad examples in the update guidelines of the claude-md-improver skill, from Anthropic's CLAUDE.md Management plugin. The first counts as obvious code information, and the guidelines reject it for a CLAUDE.md file because "The class name already tells us this." The other two are generic best practices, rejected because they are universal advice and not project-specific.

Dele deletes the three lines. What the guidelines want in their place is knowledge particular to his project, such as its commands, gotchas or configuration quirks.